**`unavailable` plus zero cache reads. So my prompt changed?**

You can't conclude that. In Claude's cache diagnostics for the Messages API, the `cache_miss_reason` types `unavailable` and `previous_message_not_found` both mean no comparison was produced. With no verdict on whether the request changed, there is nothing to interpret against `usage.cache_read_input_tokens`. The same goes for `cache_miss_reason: null`, which marks a comparison still pending; check the next turn instead. This Python filter keeps only reasons that report a real change:

```python
diag = response.diagnostics
if diag is not None and diag.cache_miss_reason is not None:
    if diag.cache_miss_reason.type.endswith("_changed"):
        print(diag.cache_miss_reason.type)
```

If `unavailable` keeps appearing, hold prompt-affecting parameters such as `tool_choice`, `thinking` and `output_config` constant, since a difference in those is one of its causes.